**Q: I'm new to trial statistics. I assumed the condensed Clinical Trial Forecast reports would explain terms like "estimand" as they go. Do they?**

A: They are not meant to. The `condense_part.md` prompt of Anthropic's Clinical Trial Forecast skill, in the anthropics/life-sciences repository, tells Claude to write for a reader with a pharma development or biostatistics modelling background. It says that standard terms of the trade "need no explanation and should be used." The examples it lists are responder difference in percentage points, non-responder imputation, estimand, co-primary, alpha allocation, attenuation, winner's curse, tetrachoric correlation, mixture prior, conditional power and Monte Carlo interval. The same prompt also lists background that a specialist already knows among the things to delete when cutting a report part down to its word ceiling.